**Where to start Claude Code so that sandboxed Git commands can write**

The folder in which you launch Claude Code affects Git when Bash sandboxing is on. Launching inside a subfolder of a repository can leave `.git` beyond the folders that sandboxed commands may write to. Starting again from the root of the repository, or of the worktree, resolves this. The Git error that points to a subfolder launch is `Unable to create '…/index.lock'`.